**Python, `max_tokens=128000`, and all I want at the end is the text. Shortest safe way with the Anthropic SDK?**

Open a stream and let the SDK consume it. Inside the `with` block, `stream.get_final_message()` reads the whole stream without any event handling on your side and returns a complete `Message`, identical to what a non-streaming call returns:

```python
client = anthropic.Anthropic()

with client.messages.stream(
    max_tokens=128000,
    messages=[{"role": "user", "content": "Draft a complete user manual..."}],
    model="claude-sonnet-5",
) as stream:
    message = stream.get_final_message()

print(next(block.text for block in message.content if block.type == "text"))
```

The last line picks the first content block of type `text`. Streaming is used here because a large `max_tokens` on a non-streaming request risks a dropped idle connection.